An empty desktop gives Claude little to work with. To look something up on the web, write a document, edit some text or organize files, Claude needs the matching program inside the sandbox it controls. For that reason the computing environment for the computer use tool on the Claude API (`computer_toolset_20260801`) comes with preinstalled Linux applications, such as file managers, text editors, LibreOffice and the Firefox browser. These are examples of such software, not a complete list.